The single source of truth for an organization's Agent Skill source files should be Git. A Skill is a directory holding `SKILL.md` and any bundled files, so it maps naturally to one Git-tracked folder. This arrangement matters most when the same custom Skill is deployed to more than one surface. The Claude API, claude.ai and Claude Code do not sync custom Skills, so each holds a separately uploaded copy, and the files in Git are the ones that count as authoritative.